**My understanding is that Anthropic backed up its research claims for Claude Opus 4.6 with benchmarks about digging facts out of messy data. Do I have that right?**

Yes. In its February 5, 2026 finance article, Anthropic reported that Claude Opus 4.6 improved on both BrowseComp and DeepSearchQA. Those two benchmarks test a model's ability to extract specific information from large, unstructured data sources. Anthropic said that in practice users can hand the model a dense set of documents and get a specific, focused answer instead of a simple summary.

Research was one of three dimensions in which Anthropic claimed Claude Opus 4.6 was best in class. The other two were analysis and creation of deliverables.